**The beneficiary tables in the fraud-detection skill's claims schema**

The fraud-detection skill in Anthropic's anthropics/healthcare repository screens a payer's claims after they have been mapped into a canonical schema of six tables. Two of those tables, `members` and `enrollment`, describe the people covered rather than the services billed. The skill's onboarding guide, LOAD-CLAIMS.md, states that both are filled from the payer's member master or 834 enrollment feed, and that neither is derived from claims.

The `members` table has one row per person, and `bene_id` is its primary key. Its `dob`, `dod`, `sex` and `zip` values are copied straight from the member master. Among these, `dod` (date of death) drives the after-death check in detector D3. The remaining fields serve as context for adjudication and synthesis.

The `enrollment` table is the coverage timeline. Each row represents one contiguous coverage span, so a person can have several rows. Its seven columns are:

- `bene_id`
- `plan_id`
- `program`
- `enrolled_state`
- `effective_from`
- `effective_to`
- `term_reason`

Within a single payer feed, `program` does not vary. It records the payer's line of business, so a Medicaid managed care organization (MCO) loads `medicaid` and a Medicare Advantage (MA) plan loads `medicare`.

The two tables therefore differ in grain. A person appears once in `members`, while `enrollment` holds as many rows for that `bene_id` as there are contiguous spans of coverage.